**What the sign-out button revokes**

Dana, a financial analyst, finishes a session with Claude in Excel on a loaner laptop. She wants to be sure the login she used there cannot keep renewing itself. Signing out of the Claude for M365 add-in addresses this. It asks Anthropic to revoke the Claude account sign-in held by that task pane, so the sign-in can no longer obtain new access tokens. The same applies when her organization manages the add-in from the Enterprise Admin Console.

Two limits matter. The add-in sends the revocation request a single time and makes no second attempt if it fails. Also, if Dana signed in separately in an Office app that has its own storage, such as Word on macOS, that sign-in is not revoked. She has to open the add-in in that app and sign out there as well.